For AI agents that handle search engine optimization (SEO) and Search Console tasks, the Claude plugin marketplace on claude.com lists a bundle of 9 skills. Surendran B made it, and the marketplace marks it "Anthropic verified". The plugin that packages these nine skills is named SEO Skills.